**Q: We certified a revenue query in Claude Data that we no longer want treated as official. How do I undo that, and does it touch anything else?**

Turn off "Certify query" on that query and click "Save." That removes the certification. Note the button: certifying ends with "Publish," while removing a certification ends with "Save."

The change does reach beyond the query. Dashboards that use it lose their certified badge, the marker that appears on charts built on queries your data team has approved. If several dashboards rely on this revenue query, expect the badge to disappear from them. Certified queries are a beta feature of Claude Data.